An intern at a recruiting firm has connected an AssemblyAI real-time transcriber for Zoom interviews. His mentor asks how the audio reaches it, where the words show up and what stops it once the call is over.

The AssemblyAI example in the partner-built Zoom plugin's RTMS skill answers each question with one handler. `client` is the `@zoom/rtms` client, and `transcriber` comes from `aai.realtime.createService({ sampleRate: 16000 })`:

```javascript
transcriber.on("transcript", (transcript) => {
  if (transcript.text) {
    console.log(`[AssemblyAI]: ${transcript.text}`);
  }
});

client.onAudioData((buffer, timestamp, metadata) => {
  transcriber.sendAudio(buffer);
});

client.onLeave(() => {
  transcriber.close();
});
```

Audio travels through `transcriber.sendAudio(buffer)`, called for every buffer that `onAudioData` delivers. The recognized words arrive in the `"transcript"` event as `transcript.text`, which the example logs only when it has content. Shutdown happens in `onLeave`, which calls `transcriber.close()`.